A ski resort's lift-and-lodging assistant is busy all weekend and nearly idle on Tuesday nights. Its engineer wants to upgrade the Google Kubernetes Engine (GKE) cluster on Friday and convert the sandboxes the following week, assuming that nothing can break in between.

That gap is risky for self-hosted Claude Managed Agents, where each session runs its shell and file tools in its own sandbox pod. During the move from the Agent Sandbox add-on's `v1alpha1` API to `v1beta1`, sandboxes can stop working at any time from the cluster upgrade until the move ends. From 1.36.3-gke.1767000, GKE serves both APIs and unmoved sandboxes can break.

The engineer should rehearse the whole procedure on a staging cluster first. The production move, starting with the cluster upgrade, then belongs in a period when few sessions are running, which here means Tuesday night.